A `WorktreeCreate` hook in Claude Code gets the worktree name as JSON on stdin and prints the path of the directory it made, which becomes the session's working directory. This `settings.json` example is for SVN:

```json
{
  "hooks": {
    "WorktreeCreate": [
      {
        "hooks": [
          {
            "type": "command",
            "command": "bash -c 'NAME=$(jq -r .name); DIR=\"$HOME/.claude/worktrees/$NAME\"; svn checkout https://svn.example.com/repo/trunk \"$DIR\" >&2 && echo \"$DIR\"'"
          }
        ]
      }
    ]
  }
}
```

`jq -r .name` extracts the name, `>&2` redirects the checkout output to stderr, and `echo` emits the path.